When data analyst Hannah types `claude`, the terminal freezes, yet asking for the version prints a number. A colleague sees a crash at the same point on Windows.

A Claude Code install that reports its version but crashes or hangs on startup calls for checking the binary, the program file itself. First confirm that it exists and is executable. On macOS or Linux:

```bash
ls -la "$(command -v claude)"
```

In Windows PowerShell:

```powershell
Get-Command claude | Select-Object Source
```

Then confirm that the binary can execute:

```bash
claude --version
```

All of these commands assume `claude` is on PATH, the list of folders the shell searches for commands. If `claude --version` answers with command not found, the problem is different: fix PATH first and come back to these checks afterward.